Anthropic's text editor tool gives Claude a way to view, create and edit text files through the Claude API. Its schema comes from Anthropic, which is why it is described as an Anthropic-defined or Anthropic-schema tool. With it, a supported model such as claude-opus-5-6 can debug, fix and improve code or other text documents by interacting with the files directly. The result is hands-on assistance, where the file itself is modified, instead of a reply that only suggests changes.